A logistics company runs its shipment-tracking agents on its own servers and has built maintenance scripts, application imports, and on-call alerts around release 0.15.0 of self-hosted Claude Managed Agents. The operations team plans to move to release 0.20.0 and wants to know which of that tooling needs edits.

Releases after 0.15.0 use a different name: `cma-onprem` becomes `cma-server`. Anyone upgrading from 0.15.0 or earlier has to update the scripts, imports, and alerts that name a command or an SDK helper package. The team should search its repositories and monitoring rules for `cma-onprem` and change those references to `cma-server`.

Kubernetes objects are handled through a setting. On Kubernetes, `helm upgrade` requires `earlierNames` in the server values file. A server Deployment named `cma-onprem` takes `earlierNames: true`, and commands against that cluster then use the earlier object names.